# Four wrong assumptions about Claude Tag resources in Terraform

Anthropic's Terraform provider manages Claude Tag channels, Slack workspaces and Bundle targets (the attachments of a Bundle to a channel or workspace). The Claude Tag API behind it is a beta limited to Claude Enterprise organizations. These beliefs lead to surprises.

**"Destroying the workspace resource resets the workspace."** It leaves the settings in place. Terraform simply stops managing the workspace behind `anthropic_beta_claude_tag_slack_workspace`. A reset takes an apply of `settings = {}` ahead of the destroy. That apply may flip Claude on or off for the entire workspace, and it fails where a restricted runner pool is stored.

**"Destroying a Bundle target is only bookkeeping."** Destroying `anthropic_beta_claude_tag_bundle_target` has a live effect: the Bundle is detached from its channel or workspace.

**"Editing `slack` updates the channel in place."** The `slack` argument of `anthropic_beta_claude_tag_slack_channel` holds Slack's workspace and channel IDs, and new values force a replacement. The previous channel leaves Claude Tag for good. If the incoming channel was already set up, it is treated like any first apply, which clears the settings you omit among `enabled`, `instructions`, `model`, `environment_id` and `guest_policy`.

**"A valid configuration always applies."** A restricted compliance configuration, zero data retention being one example, narrows what an apply can do. The API turns down requests to set up a channel, attach a Bundle, or change a setting. Removing a channel still goes through, even with Claude on.